**Running many commands over one MCP connection**

Connecting once to a Model Context Protocol (MCP) server and then issuing command after command against a named connection is a workflow that the MCP Inspector package supports. The connection stays open across those commands, so the developer does not establish it again for each one. The tool for this is `mcpdo`, which arrives with `@modelcontextprotocol/inspector` and sits on the Inspector's shared core. Its status is experimental.